**Enable Claude Tag in this workspace / in this channel**

**Enable Claude Tag in this workspace** and **Enable Claude Tag in this channel** are switches at the top of the **General** tab on a Slack workspace's or channel's page, under the **Channels** tab. Turning one off stops Claude from responding in that scope even if someone invites it back. An @-mention then receives a disabled notice instead of a reply, except in a Slack Connect channel, where Claude posts no notice. Only an Owner or a Claude Tag admin can change these switches.